**Q: Part of our workflow lives in an old desktop program with menus and dialog boxes. What does Claude Platform offer for working a graphical interface like that?**

Look at the computer use tool. It gives Claude three capabilities: taking screenshots to see the screen, controlling the mouse, and controlling the keyboard. Together they let Claude interact with a desktop environment autonomously, checking what is displayed and then clicking or typing in response. The current version is a toolset named `computer_toolset_20260801`, declared in the `tools` array of a Messages API request. It is a client toolset, so Claude requests each action and your application carries it out in an environment you control. Computer use has risks that standard API features don't, so a dedicated virtual machine or container with minimal privileges is the recommended place to run it.